A finance partner reviewing a security team's budget request wants to see an example of AI automation that has been converted into staff hours. She needs real counts, not impressions.

Anthropic published such figures for CLUE (Claude Looks Up Evidence), the detection and response platform its Detection Platform Engineering team built with Claude Code. Based on 30 days of usage, CLUE automated roughly 12,000 queries and 27,000 tool calls. A tool call here is Claude using one of the connections to Anthropic's internal systems, each of which would otherwise mean opening a separate console or interface. Anthropic estimated that doing the same work manually would have taken 1,870 hours, which it also expressed as 234 person-days. The hours figure is Anthropic's estimate, and the results were generated using Claude Sonnet and Opus models.